Real-estate brokerages subscribe to a listing-description writer whose Claude traffic all runs through Microsoft Foundry. Its developer wants each brokerage identified separately, so that a safety enforcement action can apply to one brokerage instead of the whole organization. She searches Foundry for a place to register customers and finds none.

The feature she needs is user profiles: one record per end customer, created through the `/v1/user_profiles` endpoints. Microsoft Foundry doesn't have those endpoints, and neither do Amazon Bedrock or Vertex AI. Profiles have to be created in a Claude API organization. For Bedrock and Vertex AI, an organization on Claude Platform on AWS works too.

So she calls `POST /v1/user_profiles` on the Claude API with a Developer API key and stores each returned `uprof_` ID. Before sending IDs, she links the organization holding her Foundry resource to that organization. This works only for deployments hosted on Anthropic.